**Decision guide: which Zoom Contact Center scenario fits the project?**

The contact-center skill in the Zoom plugin (partner-built, in Anthropic's knowledge-work-plugins GitHub repository) outlines five integration patterns in its high-level scenarios file: an agent notes app, a web chat campaign launch, native SDK mobile chat and video, a campaign-mode channel router, and a Smart Embed CRM integration. The stated goal of each one points to where it applies.

*Should the product team change web chat targeting without shipping code?* Choose the web chat campaign launch, where targeting is controlled in admin and needs no redeploy. The build adds the campaign web tag script, waits for `zoomCampaignSdk:ready`, uses `open/show/hide/close` programmatically where needed, and listens for engagement events for analytics and CRM writes.

*Do customers start chat or video from a mobile app?* Choose the native SDK scenario, whose goal also includes recovering from interruptions. The SDK context is initialized at app startup, and a `ZoomCCItem` is built for the channel. After that the service is initialized, delegates or listeners are attached, and the UI is launched.

*Does the channel depend on the campaign, decided while the app runs?* Choose the campaign-mode channel router, which selects among chat, video, ZVA and scheduled callback. It fetches campaigns by API key, inspects their channels, and builds a channel-specific item with campaign mode. A previous conflicting service is released before the new channel opens.

*Is the need notes or a softphone?* Notes that follow engagement context switching call for the agent notes app, and a softphone embedded in a CRM calls for Smart Embed.